A team lead asks her gateway admin, Yusuf, to block one more tool for the interns. Yusuf worries that writing a deny list in the interns' policy will wipe out the company-wide blocks, so he starts copying them all over.

He can stop. In the Claude apps gateway's managed policies, deny-lists and hook arrays take the union of the `match: {}` catch-all base and the specific policy, so entries from both apply. The union rule covers these keys:

- `permissions.deny` and `permissions.ask`
- `disabledMcpjsonServers` and `deniedMcpServers`
- `blockedMarketplaces` and `deniedModels`
- the `hooks` event-type arrays

Yusuf puts only the extra tool in the interns' `permissions.deny`, and the base's entries remain in force. Allow-lists behave differently: a policy's `availableModels` or `permissions.allow` replaces the base's list entirely.